SEP-2164, the Model Context Protocol (MCP) proposal created on 2026-01-28 that standardized `-32602` as the resource-not-found error code, lists its security implications as none. The change alters only the numeric value an MCP server puts in the error it returns for a missing resource, replacing the earlier recommendation of `-32002`. Access control is not affected, and neither is data exposure.